**Two CSVs, two jobs: Claude should read the comments in a survey export, and chart the numbers in a shipping log. Same upload method for both?**

The goal decides the route, so treat them differently.

The survey comments need to be read as text. A .csv file is already plain text, which gives you two options: put its contents straight into the message, or upload it to the Claude Files API with the content type explicitly set to `text/plain` and reference it in a `document` block.

The shipping log needs to be analyzed as data. Upload it for the code execution tool and pass it in a `container_upload` block, the Messages API block meant for data analysis and visualization:

```json
{
  "type": "container_upload",
  "file_id": "file_011CNha8iCJcU1wXNR6q4V8w"
}
```